`claude-haiku-4-5` is a convenience alias on the Claude API, a shorter name that stands in for a full model ID. It resolves to `claude-haiku-4-5-20251001`, the pinned snapshot of Claude Haiku 4.5. The two strings look like this:

```
claude-haiku-4-5            (alias)
claude-haiku-4-5-20251001   (pinned snapshot, the model ID)
```

The longer string, ending in `20251001`, is the actual Claude API model ID, while the shorter one points to it.